An example has to run on something, so a worked transcript in Anthropic's small-business plugin may name QuickBooks as the tool an owner is using. Saying "let's connect QuickBooks first" as advice crosses the line, because it chooses the tool for them. Notes on one connector's real quirks are acceptable too, as long as they are labelled connector-specific, and other connectors get sibling files as their traps come to light; `shared/quickbooks-report-traps.md` is the cited case. Both allowances belong to the plugin's connector-neutrality rule.